**`hostPattern` entries**

`hostPattern` is a source type in Claude Code's `strictKnownMarketplaces` managed allowlist. Its value is a regular expression compared with the host of `github`, `git`, and `url` marketplace sources.

```json
{
  "strictKnownMarketplaces": [
    { "source": "hostPattern", "hostPattern": "^github\\.example\\.com$" }
  ]
}
```

The expression can match anywhere inside the hostname, so it needs the `^` and `$` anchors to match the full host. Claude Code always counts a `github` source as `github.com`. The entry type fits a GitHub Enterprise Server or GitLab host on which developers create their own plugin marketplaces.